**Where `inferenceGatewayAutoModeServerChecks` goes: profiles and bootstrap servers**

`inferenceGatewayAutoModeServerChecks`, the key that turns Claude Desktop's server-side Auto mode checks on or off, belongs wherever the device's LLM gateway settings are held. For a managed profile that doesn't set `bootstrapUrl`, put it in the profile that already holds the gateway settings. For a bootstrap server that you host, other than a Claude apps gateway, return it in the response. Don't add the key to a profile without gateway settings, because the managed configuration would take effect and Claude Desktop would ignore gateway settings made in the in-app configuration window.